Before sending her budget planner to colleagues, Ingrid hesitates. She built it over a long chat with Claude, full of half-formed ideas, abandoned numbers and a grumble about last quarter's process. She considers starting a clean conversation and rebuilding the planner just so nobody reads all that.

The rebuild is unnecessary. The planner is a Claude artifact, a page that opens beside the conversation and has its own link. People she shares it with see the artifact and its comments, but not her conversation with Claude.

What deserves her review is the artifact itself: its content, its saved entries and the comments left on it. Any data Claude copied into it from her connected tools is also visible to whoever can open it. After that check, Ingrid clicks Share and adds her colleagues by email.